**How would I even find out whether the Claude Sonnet 4.5 retirement touches us? Do I have to keep watching the changelog, or does Anthropic tell people?**

Anthropic said it contacts affected people by email. Its deprecation notice for Claude Sonnet 4.5, dated September 30, 2026, put it this way: "anyone affected hears from us by email." So the changelog entry is not the only channel for the news. You can also check on your own side by searching your code and configuration for the model ID `claude-sonnet-4-5-20250929`. According to the same notice, applications still calling that model need to change before it retires on the Claude API on November 30, 2026, and Anthropic recommended Claude Sonnet 5.5 as the model to move to.